**If I delete `stream=True` from `parse()` to get onto `anthropic` Python 1.x, am I losing streaming that I had before?**

You lose nothing, because the argument never streamed in 0.x either. In 1.x it is gone from both `messages.parse()` and `beta.messages.parse()`, so it has to come out of every call.

What you do next depends on the value that was passed. A `parse(..., stream=False)` call just loses the argument and is otherwise untouched. Where the code said `stream=True`, move it to the streaming helper, `client.messages.stream(..., output_format=Order)`, with `Order` being your Pydantic model. The helper supports the same structured-output types as `parse()`.